**Aren't ZDR and HIPAA readiness a package deal on the Claude API? If thinking titles qualify for one, I figured they qualify for both.**

For this feature they differ. Thinking titles, the status lines streamed in beta by the Messages API, are eligible for zero data retention (ZDR), with restrictions that apply to Covered Models. They are not eligible for HIPAA readiness.

The HIPAA limit is enforced on the header itself. When an organization is HIPAA-enabled, any request that sends the `thinking-display-titles-2026-12-01` beta header gets a 400 error. Changing `thinking.display` while keeping the header therefore doesn't fix the call. Such an organization should omit the header and set a display value other than `"titles"`.